**I manage our Claude workspace, and a colleague runs Entra. Who needs which permissions to get SSO going?**

You need rights on both sides. In Claude, the required role depends on the type of organization. On a Team or Enterprise plan, the person configuring single sign-on must be an Owner or Primary Owner. In a Console organization, the Admin role is required. In Microsoft Entra ID, the work calls for either the Global Administrator role or the Application Administrator role. Check both sets of roles before starting, since the setup involves working in Claude's Identity and access settings and the Entra Admin Center side by side.